**Q: Teardown and release updates for a Zoom Meeting SDK iOS app: what should I check?**

The fifth check in the Meeting SDK iOS 5-Minute Preflight Runbook, a file in the partner-built Zoom plugin for Claude, covers cleanup and upgrade posture. For cleanup, leave the meeting and release SDK resources cleanly, and remove listeners and subscriptions during component or app teardown. For upgrades, re-check the quarterly version enforcement windows before release updates. These items come after the runbook's event and state handling check and before its quick probes.